A travel company's itinerary agent relies on a custom skill that has gone through several revisions. One revision was uploaded by mistake. The developer wants to look at it, confirm it is the wrong one, and remove that revision alone.

In the Claude Skills API, each version of a skill has its own path, built from the skill's ID and the version:

```
GET    /v1/skills/{skill_id}/versions/{version}
DELETE /v1/skills/{skill_id}/versions/{version}
```

GetVersion, the `GET` request, fetches that single version for inspection. DeleteVersion, the `DELETE` request on the same path, deletes it. The full path matters: the shorter `DELETE /v1/skills/{skill_id}` is a separate operation, DeleteSkill, which deletes the skill. These endpoints are out of beta and work without an `anthropic-beta` header.